**Q: The names `/onboarding` and `/prospect-intake` in Claude for Financial Advisors sound like the same thing to me. Don't both of them bring in new clients?**

They don't overlap. In Anthropic's Claude for Financial Advisors plugin, `/onboarding` sets up the advisor. It is a guided first-run setup that learns the advisor's firm, priorities and tech stack, then connects their tools and runs a sample demo. The `/prospect-intake` skill is the one concerned with a potential client. It takes a prospect's statements and normalizes them into three outputs: a summary, an analyst handoff and a what-to-expect memo.